`/ip-legal:portfolio`, from the ip-legal plugin in Anthropic's claude-for-legal repository, behaves like `--report` when run with no arguments. It shows deadlines in the next 90 days in five urgency groups: lapsed/grace, due within window, upcoming, agent-managed and unknown. The `--days` option sets another window, with 30, 60, 90 or 180 being typical:

```
/ip-legal:portfolio --report --days 180
```

The skill tells Claude always to begin the report with the work-product header and to end it with the verification caveat, which directs the user to confirm deadlines with the relevant registry.